Reaching half of the current rate limits is the threshold for asking for more on the Claude API. Once usage is at 50% of those limits or above, a customer who needs extra room can request higher limits, and the place to do so is the Claude Console. Below the 50% mark, that request is not yet open to them. Deposits and purchases offer no shortcut, as they do not move a customer to a higher usage tier.